**Q: I approved a connector a moment ago, then listed requests to confirm, and it still says pending. Did my approval fail?**

Not necessarily. In the Connectors API (beta, Claude Enterprise organizations only), a recent decision on a Connector Request may not show in reads right away. The same holds for a recent block change. It makes no difference whether the change was made through the Connectors API or in claude.ai.

An immediate call to `GET /v1/organizations/connector_requests` can therefore still return the earlier state, so read again later before concluding that the approval failed. There is also another way for `pending` to appear: when a member asks for the connector again after a decision, the same Connector Request returns to `pending`.